**Q: Honestly, I always get setup steps tangled when there's an app, a webhook and a server involved. Can something guide me through the Slack Managed Agents quickstart?**

Claude can drive it for you. From a copy of the anthropics/claude-quickstarts repository, run these three commands:

```bash
cd managed-agents/slack
bun install
claude "walk me through setting this up"
```

The last command has Claude read the project's `skill.md`, the file holding the quickstart's mental model, gotchas, setup checklist and debugging guidance. Claude then takes you through the Slack app, the agent and webhook, the env vars and `bun run dev`, in the order that works. Sequence counts here, because Slack verifies the Request URL the moment you save it and the server has to be up first.